An image-only `screenshot` result gets no `Tab Context` footer, the tab summary that the Claude API renders from a `browser_state` block in the browser use tool (`browser_toolset_20260801`). Nothing is rendered or remembered for that result, and the context appears on the next result that has both text and the block. Put a short text block beside the image to deliver the change right away. One exception applies: if the block reports a download event, the API adds download lines as a text block and the footer follows them.